A writer who compiles a weekly newsletter for early-stage founders heard that Anthropic had added more to what it gives young companies, and she wanted the date and the list right before publishing. The place to look is Anthropic's Claude changelog, which on October 6, 2026 carried an entry titled "Claude Startups expands member benefits." It named four kinds of benefit that Claude Startups members could now get: a free year of the Claude Team plan, API credit, partner offers, and office hours.

Her item should give that date and those four benefits. It should also note the update of October 13, 2026, in which Anthropic said the current cohort was full and new applications were not being accepted at that time.